`LoggingManager`, defined in `src/logging_utils.py` of the archived Long-Horizon Coding Agent Demo, wraps `print()` in `claude_code.py` so that output gains timestamps and is written to a log file. Its reach is limited to the agent session loop. It does not apply in `bedrock_entrypoint.py`, where the ONBOARDING.md guide says to use `logger.info()` from Python's `logging` module.